**Questions and answers on the status of claude-code-playground**

*Is anthropics/claude-code-playground an Anthropic product?*
It is not an official one. The GitHub repository is a playground of Claude Code setups, skills and demos, made up of things the Anthropic DevRel team found useful or fun and wanted to share.

*Who looks after it?*
The Anthropic DevRel team is the maintainer.

*Does being maintained mean that every example runs?*
No. Entries are provided as-is, with no support and no guarantee that they still work. Claude Code, the Claude API and the models all change, and examples may break when they do.

*Can someone outside Anthropic report a broken entry or send a fix?*
The repository is not accepting outside contributions yet. An issue or pull request from outside Anthropic may be closed without review. The README refers readers to `CONTRIBUTING.md` on this point.

*Does an automated pipeline put new entries in the public repository?*
Never. No CI job, bot, webhook or scheduled task publishes entries there. In the README's words, "CI only checks; it never publishes."

*Is anything automated in the public repository?*
Only two things are: Dependabot, which keeps the pinned GitHub Actions current, and the CLA check.